To keep an API key outside the virtual machine (VM) of a Claude Code cloud session, the key is added to a request only after that request leaves the VM. One condition applies: the destination must be a host on the user's list. The component that adds the key is Anthropic's agent proxy, and the feature that works this way is called network secrets.